A TypeScript backend powers a recipe app that suggests ingredient swaps. Its developer is wiring in Claude Opus 4.6 on Amazon Bedrock and is unsure which npm package to add, or whether to take the newest release.

Anthropic publishes a TypeScript package for Bedrock, `@anthropic-ai/bedrock-sdk`. For the `bedrock-runtime` endpoint, the install command selects major version 0:

```bash
npm install @anthropic-ai/bedrock-sdk@0
```

The `@0` suffix picks the last major version released before API version `2026-10-21`. The newest SDK sends `2026-10-21` by default, including on Bedrock, while Claude models numbered 4.6 or lower lack support for it there and can respond with a 400 error. Since Claude Opus 4.6 is one of those models, the recipe app should keep that version pinned where the package is installed.